Six days had passed before anyone at a plant-identification app noticed that Anthropic had sent a case about flagged messages. That left a single day to look into it and answer, and the lead developer wants software to do the noticing from now on.

What arrived was a Safety Case. A team has 7 calendar days to notice one, investigate, and respond, so the count includes weekends. The Safety Cases API lets an organization's own tools find each new Safety Case, read its flagged messages, and send the team's response. It's in beta and belongs to the Compliance API, which must be turned on.

On Claude Platform, a Python job can list cases with a Console Admin API key created while the API is available:

```python
import os
import anthropic

client = anthropic.Anthropic(api_key=os.environ["ANTHROPIC_ADMIN_KEY"])

for case in client.beta.compliance.review.cases.list(limit=100):
    print(case.id, case.status.type, case.updated_at)
```

Reading a flagged message takes an access token.